**Q: My cleanup job loops over a Claude Tag Bundle's domain entries and deletes them, but it dies partway with a 400 saying "the Bundle Domain is read-only". What happened?**

The job reached a read-only entry. The Claude Tag API refuses any update or delete of a read-only domain entry with status `400`, the code `domain_read_only`, and that message, in which "Bundle Domain" is the name for a domain entry.

Have the job check `error.details.error_code` for `domain_read_only` and report those entries for a person to handle. That person edits or removes the entry in claude.ai, or asks your Anthropic account team if it isn't listed there. The Claude Tag API is in beta and open to Claude Enterprise organizations only.